**True or false: four claims about EFS eligibility**

Enterprise Frontier Safeguards (EFS) sends safety data for Claude requests to a bucket held by a platform or its customer. Offering it to customers is in beta on select models. An offering is *promptable* if end users can send open-ended prompts and get open-ended output, and a *user profile* is an API record that identifies one customer's or application's requests.

**"A non-promptable product never involves an eligibility check."** False. The check is dropped on Claude Platform when the offering is non-promptable and the platform also holds the key and bucket. A single user profile then covers the whole application. On a cloud platform the company has to ask its account team first, and Claude Platform on AWS counts as a cloud platform here.

**"A customer who holds the key and bucket must be eligible, whatever the product type."** True. Promptability makes no difference once the customer has custody. The platform takes the customer through onboarding until Anthropic approves, and only then sets up that customer's bucket and key.

**"Every platform checks and marks its own customers."** False. When Anthropic has told a platform that its customers apply directly, the platform neither checks eligibility nor marks user profiles. Each of those customers holds their own bucket and key.

**"An approved customer can pass EFS along to the people it resells to."** False as far as the platform's offer goes. If a customer serves Claude to its own customers, that further layer cannot get EFS through the platform.